An elapsed-time message is a Claude API lever for workloads where wall-clock time matters. The application tells Claude that time counts and shows how much has passed. The clock is appended as a new message following the newest user message, in the form of a mid-conversation system message on models that accept one. It is never added by rewriting `system`. In Anthropic's published runs, tasks finished sooner and cost less each, with a small loss in score, so the lever needs validation like any other tradeoff.